On a Friday, a research engineer left a long job running on a remote machine, with Claude working over SSH and a background shell tailing the output. IT planned to push the desktop app update over the weekend. The lab's third-party deployment of Claude Desktop had `userPluginMarketplacesEnabled` off.

That combination carried a risk in Claude Desktop v6.28899.2 (2026-11-19). For SSH sessions left running through that update where `userPluginMarketplacesEnabled` was off, Claude's questions and prompts went unanswered. When someone opened or messaged such a session, Claude Code restarted, and a running tool call and background shells were lost.

The safe order was to let the work finish before updating. For the engineer, that meant asking IT to hold the update on her computer until the remote job had completed.